The `data` array of the Compliance API local session list (`GET /v1/compliance/apps/sessions/local`, Claude Enterprise) holds one metadata object per session run on a user's machine. Every object has `"type": "compliance_local_session"` along with `id`, `organization_uuid`, `workspace_id`, `product_surface`, `created_at`, and `updated_at`. A nested `user` object carries `id` and `email_address`, and `tags` is an object such as `{"cost_code": "CC-4410"}` or `{}`. Expect `null` as a possible value of `workspace_id` and of `user.email_address`.